**`UIStateManager` and `ComponentManager` (planned for the email agent demo)**

`UIStateManager` and `ComponentManager` are two classes planned in the unchecked implementation checklist of the undated UI state proposal for the TypeScript Claude Agent SDK email agent demo. `UIStateManager` belongs to the Core Infrastructure phase and would provide get and set operations on persistent UI state. The same phase lists file-based discovery of templates in `ui-states/`, hot reload for those templates, and GET/PUT HTTP endpoints for UI state. `ComponentManager` belongs to the Component System phase, alongside file-based discovery in `components/`.